**Reviewing an SSO config for a multi-customer identity provider: what do I check?**

*A pull request adds an issuer to our self-hosted Claude Managed Agents server. The provider uses one `issuer_url` for all its customers.*

In that situation the `roles` entries are the only thing keeping outsiders out, so check the `auth.issuers` entry for these points:

* `groups_claim` names a claim whose values only your own callers hold.
* Each of those values appears in quotes as a `group`, without `*` or `?`.
* Every other `roles` entry is deleted.
* `default_role` isn't set.

One exception changes the review. If your own authorization service replaces the built-in roles, the server doesn't read `roles` at all, and that service must refuse outsiders.